**We want Claude Enterprise data cleaned up and sent to our SIEM and data lake. Separately, our asset team wants Claude access lined up against everything else we track. Who does what?**

Two Claude Compliance API integrations match those needs. For the pipeline, Beacon Security has a Claude connector that ingests Claude Enterprise activity and compliance data, normalizes and enriches it, and makes it available to security agents, SIEMs, data lakes and compliance archives.

For the asset team, Axonius brings Claude Enterprise into the Axonius Asset Cloud. It reconciles directory and access artifacts against the other assets and exposures in your stack to surface coverage gaps, drift and identity risk. Your Primary Owner must enable the Compliance API before either is connected.